When a Claude Enterprise member wants a completed result instead of a reply to build on, they can point Claude at the inputs. Given a quarter's budget and actuals, Claude carries out the variance analysis itself and writes up what it found in a one-page memo, which the member then reviews. Work of this kind, where Claude handles files or executes code and delivers something finished, is what unified Claude (chat and Claude Cowork brought together) calls agentic work.